build-mcpb is a skill, at version 0.1.0, in the mcp-server-dev plugin of the anthropics/claude-plugins-official repository. Its description says it should be used when a user wants to "package an MCP server", "bundle an MCP", "make an MCPB", "ship a local MCP server" or "distribute a local MCP", discusses ".mcpb files", or mentions bundling a Node or Python runtime with a server. It also covers an MCP server that works with the local filesystem, desktop apps or the OS and must install without the user having Node or Python set up.